**`ZoomCCInterface`, `ZoomCCContext`, `ZoomCCItem` and `ZoomCCCampaignInfo`**

`ZoomCCInterface`, `ZoomCCContext`, `ZoomCCItem` and `ZoomCCCampaignInfo` are the core types of the Zoom Contact Center iOS SDK, according to the iOS reference map in the contact-center skill of the Zoom plugin. That plugin is a partner-built Claude plugin for planning, building and debugging Zoom integrations, kept in Anthropic's knowledge-work-plugins repository on GitHub. The map groups these names under the heading "Core Types", apart from its lists of service protocols, delegate protocols and key methods.

```
ZoomCCInterface
ZoomCCContext
ZoomCCItem
ZoomCCCampaignInfo
```